Can a customer's isolated role get into the Claude Console on Claude Platform on AWS? Under the per-customer workspace isolation policy, it cannot. The policy's broad grant, `aws-external-anthropic:*`, has a single workspace ARN as its `Resource`, and console entry is governed by an action that attaches to no workspace ARN. The wildcard statement therefore leaves it out, and the API key statement covers only `CallWithBearerToken`. The missing action is `AssumeConsole`, and it should not be added to a role that is confined to one workspace.